**Can I answer `wait` itself with `status: "running"`?**

*Seems neat: Claude calls `wait`, I reply "running", and later I close it out. While I'm asking, what about tool calls that come from code Claude wrote?*

Neither works. With async tools on the Messages API, a call becomes async when its first result has `status: "running"`, and several kinds of call are excluded from that:

- calls to the wait tool
- calls that Claude's code made through programmatic tool calling
- calls to a server tool
- calls to a tool of the MCP connector

For `wait`, your application simply leaves the call unanswered while it waits, with no request open, and then sends an ordinary `tool_result` such as `"A result arrived."`. Only custom tools that the request defines can be async.